**Q: Fixed assets in Anthropic's 3-statement-model skill: how do I get to the net number?**

Run two roll-forwards and subtract one from the other. The D&A (depreciation and amortization) schedule in the skill's formula reference, from the model-builder plugin in anthropics/financial-services, tracks gross property, plant and equipment (PP&E) separately from accumulated depreciation:

```
Beginning PP&E (Gross)
+ CapEx
= Ending PP&E (Gross)

Beginning Accumulated Depreciation
+ Depreciation Expense
= Ending Accumulated Depreciation

PP&E (Net) = Gross PP&E - Accumulated Depreciation
```

Capital expenditure (CapEx) raises the gross balance, and depreciation expense raises accumulated depreciation. Net PP&E is gross PP&E minus accumulated depreciation, and the same file's balance sheet layout takes its PP&E, Net line from this schedule.